**External Storage**

An External Storage is Anthropic's record of a customer-owned bucket used with Enterprise Frontier Safeguards (EFS), a beta feature of Claude Platform. It is separate from the Amazon S3 bucket itself. The Admin API deletes the record by its ID, and in the Python SDK the returned object carries the deleted `id`:

```python
client = anthropic.Anthropic()

deleted = client.beta.organization.external_storage.delete(
    "estrg_01SDCCSbTxrXDpWc1phhtcfK"
)

print(f"id: {deleted.id}")
```